`event.delta.thinking` is the field that holds thinking content in a Claude API stream consumed with the TypeScript SDK. It is read on `content_block_delta` events whose `event.delta.type` equals `"thinking_delta"`; `event.delta.text` is the field for answer text instead. On Claude Opus 5.6 the request must set `thinking: { type: "adaptive", display: "summarized" }`, or the thinking text is empty.

```typescript
// stream is the result of client.messages.stream(...)
for await (const event of stream) {
  if (
    event.type === "content_block_delta" &&
    event.delta.type === "thinking_delta"
  ) {
    process.stdout.write(event.delta.thinking);
  }
}
```